Having a good model is not enough for a repeated-prompt loop to succeed, because the operator also has to write good prompts. Failures help with that: being "deterministically bad", they are predictable and informative, and they can guide how prompts are tuned. The first attempt need not be perfect, since the loop refines the work, and retry logic is handled automatically while the effort continues until success. These claims are the four principles in the README of Anthropic's Ralph Loop plugin for Claude Code: operator skill matters, failures are data, iteration over perfection, and persistence wins.